**Q: We're 80 turns into a cached Claude conversation and a brand-new tool has to come in. How much gets reprocessed?**

Only the message that you append, provided you define the tool by value. In the Messages API beta enabled by the `inline-tools-2026-09-15` header, that means placing the full definition in a `tool_addition` block inside a new `role: "system"` message. The `tools` array and all earlier messages are sent exactly as before, so the prompt cache still hits. Editing `tools` would invalidate the cache for the entire conversation.

One exception applies. When `tools` has no non-deferred tool (one declared without `defer_loading: true`), the first tool defined by value costs one full cache miss. The beta works on models that support mid-conversation system messages, such as `claude-opus-5-6`.